**Q: I keep rereading explanations of a statistics idea and still can't follow it. Is there a way to use Claude that goes beyond another explanation?**

Yes. Claude Academy has a use case for this called "Map your understanding and build lessons from the gaps." It is listed as a personal task in Claude that takes about 20 minutes. Claude Opus 5.5 works backward to the origin of your confusion: it charts which parts of the topic you already grasp, identifies the particular misconception hiding beneath them, and then creates learning material tailored to that misconception. To begin, tell Claude which concept has you stuck and describe the parts you do understand.